**Claude Console: viewing tier and limits**

The Claude Console displays an organization's current usage tier and limits for the Claude API. The usage tier is the level that defines the organization's spend and rate limits. Since organizations advance automatically through tiers up to Tier 4 as they meet usage thresholds, the tier can change over time, and the Console shows the one that currently applies.